The Google Calendar connector, once connected, lets Claude read your calendar without asking by default. Changes such as adding or deleting an event depend on your settings. To approve each one yourself, check three places before you ask for a change: **Permission mode** in the message box (if it has that setting), the connector's **Tool permissions**, and the approval mode of each scheduled task that uses Google Calendar.